**MCP server logs in Claude Code 2.1.327**

MCP server logs in Claude Code were changed in version 2.1.327 (November 17, 2026) to record less about elicitation requests and hook answers. From that release, the logs kept three things for them: the mode, the action, and the field names. The full contents of the requests and answers were no longer written to the logs.